Tribe AI's Brand Voice plugin includes a brand-voice-enforcement skill whose before/after examples, written for a fictional B2B SaaS company, give each content type its own tone settings. For the LinkedIn post there are three. Formality is LOW-MEDIUM, which is casual enough for LinkedIn and professional enough for B2B. Energy is HIGH, expressed through short sentences and a bold opening statistic. Technical depth is LOW, so the post focuses on outcomes and stays accessible to any reader.